A long-running agent on Claude Platform can face several context problems together, and it need not pick a single fix. Loading fewer tool definitions is the job of tool search. Spreading the cost of the remaining definitions over many requests falls to prompt caching, and clearing outdated results falls to context editing. These three, along with programmatic tool calling (running a chain of tool calls as one script), work side by side because they solve separate parts of the problem.